**Q: For a Zoom RTMS bot that pulls streams across international links, I'd guess I should lengthen the reconnect base delay. Is that right?**

Yes. The RTMS (Real-Time Media Streams) bot example in the partner-built Zoom plugin for Claude, in anthropics/knowledge-work-plugins, advises raising `reconnect_base_delay_ms` for international connections and lowering it on a local network. Its default is 2000 (2 seconds), the first delay in an exponential backoff of 2s, 4s, 8s and so on. The companion setting for mid-stream drops is `reconnect_max_attempts`, which defaults to 3. The example suggests more attempts for critical meetings or unstable networks, and fewer for cost-sensitive batch processing. These two govern reconnection after network failures mid-stream, separately from the settings for the initial connection.